**Worked example: planning a Claude Code onboarding for six developers**

An engineering manager wants her team of six to adopt Claude Code, the Anthropic product that developers use to plan, write, debug, and ship software with Claude wherever they code. She divides the plan into three parts.

**Deployment.** The company intends to introduce the tool across the whole organization, so the manager involves the IT group. Claude Academy has an entry for admins and IT staff in this position, pointing to guides that cover setup, governance, and rollout. She hands those three subjects to IT and keeps the developers' learning for herself.

**Training time.** She assigns the Claude Academy course Claude Code 101. The course has 12 lessons and 1 quiz, and its length is 1.5 hours. For six people the budget is 6 × 1.5 = 9 person-hours.

**First-day goal.** She writes a checklist that follows the path from zero to a working session. Each developer installs Claude Code, signs in, and ships a first change. She counts a developer as onboarded only after the third item, since the first-day path runs through to a shipped change.

The finished plan has one owner for each part. IT works from the setup, governance, and rollout guides, the manager reserves 9 person-hours for the course, and every developer reports back once a first change has shipped.